**Two outcomes of a second `tool_definition` under one name**

A `tool_definition` sent for a name that already has one is judged by its content on the Claude Messages API (beta header `inline-tools-2026-09-15`). If it matches the earlier definition exactly, nothing changes, which makes resending safe on a retry. If it differs, it takes over from that position in the conversation onward. Replacement is the supported route for changing a tool's schema or moving a server tool to a newer version. Reusing the name for a different type of tool is an exception and returns a 400 error.